**Full-history loops leave the counting to the server**

Some agent loops never summarize or rewrite anything and send the entire conversation with each Claude API request. For these, the server tracks the task budget countdown without help from the client. A task budget is an advisory token allowance, set as `task_budget` in `output_config`, in beta under `task-budgets-2026-03-13` for models including `claude-opus-5-5`. The field to omit in such a loop is `remaining`. Decrementing it while resending full history under-reports the budget, and the countdown drops faster than it should.